Giving Claude a lasting picture of a user's work is the aim of one Claude marketplace plugin, whose listing calls the result a "persistent understanding of your work." It pursues that aim by three means. One is task management, another is workplace memory, and the third is a visual dashboard. That plugin is called Productivity.